When a job lives in a person's files, browser and tools, it helps to have Claude do the work in those places and bring it to completion. Anthropic's product for this can run on the person's own computer and operates agentically, which means it takes action across those resources to finish the task. That product is Claude Cowork, the alternative to talking the job through in Claude Chat.